**Q: Once Dreaming finishes, it has overwritten my old Managed Agents memory store, so there's nothing left to tidy up. Right?**

A: Not quite. Dreaming in Claude Managed Agents reads an existing memory store and past session transcripts, then writes its distilled memories into a new store. Retiring the old one is a separate, optional step in Anthropic's "Agents that remember" workshop. With the preview `ant` CLI, where `$MEM` is the original store's ID, the command is:

```bash
ant beta:memory-stores archive --memory-store-id "$MEM"
```

The Console route takes three steps. Go to **Memory Stores**, click the three dots on the relevant store, and choose Archive. In the workshop, this comes after creating a session that points at the dream's output store.